An on-call engineer named Tomasz asks an agent how a repository's continuous integration (CI) is doing, then wants to ask about "the recent failures" without spelling out which repository or which failures he means. That phrase only makes sense if the agent remembers the first answer.

In the Claude Cookbook's Observability Agent notebook (September 12, 2025), the Python helper `send_query`, imported from the cookbook module `observability_agent.agent`, accepts `continue_conversation=True`. Passing it continues the previous conversation, so a second question can go deeper into what the first one found. The notebook first asks for the CI status of facebook/react and then follows up like this:

```python
result2 = await send_query(
    "Are there any flaky tests in the recent failures? You can only make one tool call.",
    continue_conversation=True,
)
```

Tomasz can chain his own questions the same way, starting broad and narrowing down.